Noor's editor underlines her code in red. She is writing a TypeScript function that runs before her agent touches a file, and she can't read the file path from the data it receives without a type complaint.

Her function is a hook callback in the TypeScript Claude Agent SDK, and two casts solve the problem. First, she casts `input` to the specific hook type for type safety, here `PreToolUseHookInput` for the `PreToolUse` event that runs before a tool call. Second, she casts `tool_input`, because the SDK types it as `unknown`:

```typescript
import { HookCallback, PreToolUseHookInput } from "@anthropic-ai/claude-agent-sdk";

const logPath: HookCallback = async (input, toolUseID, { signal }) => {
  const preInput = input as PreToolUseHookInput;
  const toolInput = preInput.tool_input as Record<string, unknown>;
  const filePath = toolInput?.file_path as string;
  console.log(filePath);
  return {};
};
```

With `Record<string, unknown>` in place, properties such as `file_path` become readable.